The Token and Scope Troubleshooting guide in the Zoom plugin, a partner-built Claude plugin in Anthropic's knowledge-work-plugins repository, includes a step titled "Scope Changes Require Re-Consent (User OAuth)". It explains that if scopes are added after users have already installed or authorized the app, existing users may need to reauthorize so the new scopes are granted. The matching entry among the guide's common fix patterns for User OAuth is to add the missing scopes and then reauthorize users.